Pre-filled Terraform commands in the Claude Console depend on Anthropic knowing which Google Cloud Storage bucket you intend to use for customer-owned storage under Enterprise Frontier Safeguards, which is in beta. You supply that information by registering the bucket. The step writes an entry on Anthropic's side only, so no resource gets created in your Google Cloud project. In Admin API requests and responses, this entry goes by External Storage. On Claude Console screens, the identical entry is called a storage destination.